A biotech analyst planning a trial forecast wants to know how a long report stays coherent when new research keeps arriving. She suspects one agent juggles the whole document at once.

The Clinical Trial Forecast skill in Anthropic's GitHub repository anthropics/life-sciences has a prompt for this job at `clinical-trial-forecast/prompts/integrator.md`. This integrator prompt tells an agent to maintain the evolving synthesis, a running cited summary, for one report section only. It is a template, and its opening line carries placeholders that are filled in with the specifics:

```
You maintain the evolving synthesis for ONE report section of a {{report_kind}} on "{{indication}}" (goal: {{goal}}): section "{{section_title}}" — question: {{section_question}}.
```

The agent therefore learns the kind of report, the indication, the goal, the section's title and the question that section must answer, and its assignment is limited to that section.